# Memo to MCP server owners: your server is about to be reached through two installs

Our Claude Enterprise MCP tunnel runs on one Docker Compose host today. We are adding a second host with its own install of the tunnel stack, so that the tunnel keeps serving if either machine stops. One behavior of the tunnel drives everything in this memo: any connected tunnel client can receive a request. With two installs, a given request may come in through either host.

**What we need from you.** Confirm that your MCP server accepts a request for a session that started through another install. Consider a session whose opening request travels through host A and whose next tool call travels through host B. Your server has to accept that second call. This requirement applies to each MCP server behind a tunnel that has several installs.

**What the platform team handles.** Both installs need the same routes, because a request for your server can reach either one. The added host starts with a copy of the first host's `config/` directory, and we will keep the routes matched whenever one is added or changed.

**How we will verify the new host.** We start it with:

```bash
docker compose up -d
```

After checking the connection, we make test tool calls. One successful call doesn't settle the matter, since the original host may have handled it. We repeat the call until the new host's own `mcp-proxy` log records `request completed` with a status of `200` or `202`.